**A coworker on a Mac fixed her localhost problems in Claude Code's sandbox with `allowLocalBinding`. I set it on WSL2 and nothing changed. Why?**

`sandbox.network.allowLocalBinding` is effective only on macOS. On a Mac, the default value `false` means sandboxed commands can't listen on a port or connect directly to servers on localhost, and `true` lifts both restrictions. That is what your coworker changed.

Linux and WSL2 work differently: each sandboxed command has its own loopback interface, so the key has no effect there whichever value you set. To reach a server on the host from those platforms, follow the Claude Code troubleshooting topic "A sandboxed command can't reach a server on localhost."